**Q: When a subagent's API calls become tools for the main agent, is it one tool per endpoint?**

A: No. Anthropic's single-agent-loop-kit advises grouping a folded subagent's tools by what the user wants, not by API. Its example is a subagent that always called three endpoints in a row: those three calls become one tool. Two related guidelines shape the same tools. Each should return raw results, so that the main agent sees the data itself and not another model's summary of it. The kit also asks for reuse: if another subagent already wraps the same API, the main agent needs that tool only once.